# Self-test: predict what the web tools return

These exercises cover `web_search` and `web_fetch` in Claude Managed Agents (beta). Each uses a cloud environment with `limited` networking, where `allowed_hosts` is the environment's host list and `allowed_domains` is an enabled web tool's list.

**1.** `allowed_hosts` holds `example.com`. Does it match `www.example.com`?
*No. An environment entry without a wildcard matches that exact host. The same entry in `allowed_domains` would match the domain and all its subdomains.*

**2.** The agent must read `example.com` and every subdomain. What goes in `allowed_hosts`?
*Both `example.com` and `*.example.com`, because the wildcard leaves out the bare domain. If all subdomains are not needed, list exact hosts.*

**3.** `web_fetch` lists `example.com`, and `allowed_hosts` lists `*.example.com` alone. Is the session created?
*Yes. The check at creation accepts `example.com` as falling within the wildcard. The tool nevertheless gets nothing from `example.com` itself.*

**4.** `web_fetch` lists `example.org`, which `allowed_hosts` does not cover. Your application creates a session. What happens?
*The request fails with a 400 error. Adding that entry through a session update fails the same way.*

**5.** The configuration from question 4 is started by a manual run of a deployment. What changes?
*The session is created, as it would be on the deployment's schedule, and the tool returns nothing from hosts outside `allowed_hosts`.*

**6.** An administrator turns off web search on the Capabilities page of the Claude Console. Does a session end when the agent searches?
*No. The setting applies in sessions, but the agent receives an error result and the session carries on.*

**7.** The administrator restricts domains instead, and a URL passes the tool's list but not the organization's. Is it fetched?
*No. A URL or search result must clear the organization's restrictions and the tool's own domain lists.*